A board game rules assistant is getting a startup check. If an operator configures a Claude model and also switches on "let another model try when this one declines", the service should confirm that the pair is valid before accepting traffic.

That switch maps to server-side fallback, a beta on the Claude API and on Claude Models on Google Cloud (Anthropic managed), with the beta header `server-side-fallback-2026-07-01`. Ten models support it: three Opus, two Sonnet, three Fable and two Mythos. A Python allowlist for the check:

```python
SUPPORTED = {
    "claude-opus-5", "claude-opus-5-5", "claude-opus-5-6",
    "claude-sonnet-5-5", "claude-sonnet-5-6",
    "claude-fable-5", "claude-fable-5-1", "claude-fable-5-2",
    "claude-mythos-5-1", "claude-mythos-5-2",
}
```

When the configured model appears in this set, the service can send `fallbacks="default"` with `betas=["server-side-fallback-2026-07-01"]` through `client.beta.messages.create(...)`, and the API retries a refused request on another model within that call.